# Decision guide: choosing SSH hosts when `downloads.claude.ai` is blocked

Use these questions to pick hosts for SSH remote sessions when Claude Desktop on third-party (3P) was installed with the offline installer. In these sessions, Claude Desktop places a remote server and the Claude Code engine on the host.

**Which operating system does the host run?** Choose Linux. Neither program is bundled for macOS or Windows hosts. With `downloads.claude.ai` blocked, a session to one of those hosts fails, and the message says that the installer doesn't include the programs.

**Does the Linux variant matter?** Both programs are bundled for x64 and for arm64, and each architecture works with glibc or with musl. An arm64 host with musl qualifies just as an x64 host with glibc does.

**What must the host be able to reach?** It needs a route to your inference endpoint. If you configured an OTLP collector, it needs a route to that as well. The offline installer removes neither requirement.

**How much data crosses the SSH link?** Claude Desktop uploads both programs through the SSH connection, at about 100 MB for the engine and about 3 MB for the remote server. The upload repeats for every user account on the host and for every Claude Desktop version, so a host shared by many accounts receives many uploads.

**Will the engine update itself in the background?** No. Claude Desktop starts it with `DISABLE_AUTOUPDATER` set to `1`, which turns its background updates off.